**What happens after a developer passes a gateway spend cap**

Once a developer exceeds any of their caps on a Claude apps gateway, their `/v1/messages` requests stop succeeding. There are two ways out: an admin raises the cap, or a cap above $0 resets. With a `"0"` cap only the first works. The failure is recognizable by status `429`, error type `billing_error`, and `x-should-retry: false`. On gateway servers running v2.1.225 or later, `retry-after` also reports how many seconds remain in the cap's period.